`mcp_toolset` entries in `tools` name a server that is defined in `mcp_servers`, and a Python update to an `idle` session in Claude Managed Agents (beta) can send both together. Each array fully replaces the previous one. This call includes a Linear MCP server, sets an `auto` default permission policy and disables `web_fetch` and `web_search`:

```python
client.beta.sessions.update(
    session.id,
    agent={
        "tools": [
            {
                "type": "agent_toolset_20260401",
                "default_config": {"permission_policy": {"type": "auto"}},
                "configs": [
                    {"name": "web_fetch", "enabled": False},
                    {"name": "web_search", "enabled": False},
                ],
            },
            {"type": "mcp_toolset", "mcp_server_name": "linear"},
        ],
        "mcp_servers": [{"type": "url", "name": "linear", "url": "https://mcp.linear.app/sse"}],
    },
)
```